At https://platform.claude.com/llms.txt, Anthropic publishes llms.txt, an index of the Claude Platform documentation. The index is LLM-optimized, which means it is prepared for large language models to read. Claude Platform, the product it covers, includes the Claude API, its SDKs and its tools. llms.txt belongs to the platform's resources for AI ingestion, a pair whose other member is the API primer for Claude ingestion.